**"I got disconnected partway through" in Claude Tag**

"I got disconnected partway through and may not have finished" is the opening of a disconnect message from Claude Tag, the Claude app you mention as `@Claude` in Slack. The other form begins "I lost my connection". Either one reports that the sandbox, the machine running that thread's session, stopped in the middle of a turn. Because of the interruption, the step Claude was working on may be incomplete. The rest of the message either says how long to wait while Claude recovers or asks you to mention it.